An HVAC contractor handles about 40 work orders a day and asks what pulling them into Claude through Zapier would run each month. The Zapier reference in the build-connector skill of Anthropic's Small Business plugin builds that estimate from three parts.

Volume comes first: calls per month from the owner's own numbers, so 40 work orders a day is about 1,200 a month. Tier comes second, taken from the current plans and task allowances at `zapier.com/pricing.md`. Claude is told never to quote Zapier pricing from memory, because Zapier changes tiers and allowances regularly. Overage is third: the estimate says what happens past the limit, since plans differ on whether calls pause or bill as overage. A paused plan is silent, so the contractor needs to know in advance which kind he has.